A computer science student has not written her own tool server yet, but she wants to see Claude reach something running on her machine without exposing a public port. She wonders whether she needs a server ready before she starts.

She does not. The `/create-docker-mcp-tunnel` command from the mcp-tunnels plugin builds a container stack with mcp-proxy (Anthropic's proxy) and cloudflared (the tunnel agent). A third container, hello-mcp, is optional: it is a sample FastMCP server, added only if the user has no MCP server of their own to expose yet. In her case the sample gives her something to route.

Once the stack is up, Claude reaches the routed server at an address of this form, with nothing listening on a public port:

```
https://<subdomain>.<tunnel-domain>/<path>
```